A security engineer at a manufacturer has spent years tuning rules in the company's data protection tool, and staff have now started working in Claude Enterprise. He does not want to rewrite those rules from scratch for a new product. Inference hooks are the feature for this. They connect Claude to the data security tools an organization already uses, so its data loss prevention (DLP) and security policies can apply to prompts and tool calls as people work. Hooks work with security vendors, and the team keeps the policies it has already written and applies them to Claude. Anthropic announced on November 5, 2026 that inference hooks are generally available. Admins manage them in Organization settings, which is where the engineer's Claude Enterprise admin would set them up.